Incomplete setup does not stop gap tracking in Anthropic's Regulatory Counsel plugin. An overdue material gap is reported as overdue even when no escalation path is configured. A newly ingested gap with no owner in the policy library is recorded as `owner: [unassigned]`, with a prompt to complete the library's Owner column. Assignment is left open when `## Gap response process` has no triager. The suggested fix for an absent triager or escalation path is `/regulatory-legal:cold-start-interview --redo` or a manual edit of the plugin's CLAUDE.md. These three behaviors are the config-dependent fallbacks of the regulatory-legal gap-surfacer skill.